**Forcing a fresh Google sign-in for Claude's connectors**

Disconnecting a Google connector makes Claude send the user back to Google to authenticate the next time a Google Workspace feature is used in chat. The user opens the connector's details, clicks "Disconnect," and confirms with a second "Disconnect." Should trouble remain, the link can be removed from Google's side: at myaccount.google.com/connections, the user finds the Claude connection and picks "Delete all connections" in its settings. These steps address the message "Please try again. You may need to reconnect with your Google Drive account."